# Who does which job in each implementation of programmatic tool calling

Letting Claude call tools from code that it writes is a pattern, and Anthropic's hosting is only one way to realize it. A developer can also implement it on their own infrastructure, either as client-side direct execution or as self-managed sandboxed execution. The table sorts the three by who carries the work.

| Job | Client-side direct | Self-managed sandbox | Anthropic-managed |
| --- | --- | --- | --- |
| Running Claude's code | Your application, locally | Your sandboxed container | Anthropic |
| Isolation | None | Your restrictions, such as no network egress | Managed sandbox |
| Connecting code to tools | Functions are defined where the code runs | Your inter-process communication | Anthropic's secure tool call communication |

In the first column, Claude receives a code execution tool and a description of the available functions. Your application executes whatever code arrives. That code is untrusted, and tool calls can be vectors for code injection.

In the second column, you own the infrastructure as well as the communication. If a tool requires external resources, you need a protocol for running its calls outside the sandbox.

In the third column, Anthropic also takes on container management and supplies an opinionated Python environment tuned for Claude. This version requires the code execution tool at `code_execution_20260120` or later and a supported platform and model, for instance Claude Haiku 5.5 on the Claude API. It is built on the code execution infrastructure and uses the same sandbox containers, whose data, execution artifacts and outputs included, is kept for up to 30 days.